Felix, a freelance developer, runs out of web lookups while researching one client's project and is about to move on to an unrelated job. He wipes the conversation expecting a fresh allowance. It worked yesterday, but today searches still do nothing, and the only difference is a workflow he left running.

Running `/clear` at the Claude Code prompt starts a new conversation and resets the count of WebSearch calls, which is limited to 200 in an interactive terminal session. There is one exception. If work that can still spawn subagents survives the clear, such as a running workflow, the count carries over instead of resetting. That explains what Felix sees. In that situation he can still raise the cap with `CLAUDE_CODE_MAX_WEB_SEARCHES_PER_SESSION`, or wait for the refill on Claude Code v2.1.290 or later.